An `"attach"` entry in Claude Code's iOS Simulator telemetry can appear even though Claude never asked for it. Claude Desktop may log it while connecting to a simulator for a `launch` call that requires the user to approve. An `"unknown"` entry points to certain invalid calls, for instance a call naming two devices at once, while ordinary entries read like `"tap"`. All three values belong to `sdk_host.action` on the OpenTelemetry event `claude_code.host.mobile_simulator.action`, exported by Claude Code v2.1.213 and later.